**Forum answer: "My workflow invents its own agents instead of using my auditor"**

*The question.* A developer using Claude Managed Agents (beta, header `managed-agents-2026-04-01`) saved an auditor agent and listed it in `subagents.predefined_agents`. Direct delegation reaches the auditor, but dynamic workflow runs use agents the developer never created.

*The reply.* Two separate things explain this.

First, your auditor is missing from the list that workflows read. A dynamic workflow is a program the agent writes to run many agents in the background, and it picks saved agents from `workflows.predefined_agents`. An entry in the `subagents` list is not copied across. To have the auditor reachable both ways, list it twice. The entry forms and rules are identical in the two places.

Second, the unfamiliar agents are inline agents. They aren't saved anywhere and come into existence when work is handed out. Under `workflows`, the workflow defines them and writes a system prompt for each. Under `subagents`, the session's agent defines one at the point of delegating.

If runs should use only version 2 of your auditor, list it with that version and switch inline agents off for workflows:

```json
{
  "multiagent": {
    "type": "multiagent_20261001",
    "workflows": {
      "type": "enabled",
      "inline_agents": { "type": "disabled" },
      "predefined_agents": [
        { "type": "agent", "id": "agent_01Lm4cV8yQ2tNs7XbKdR5h", "version": 2 }
      ]
    }
  }
}
```

Substitute your auditor's ID, and keep your `subagents` setting in the definition so that direct delegation continues. The `workflows` setting above governs workflows only, so inline delegation under `subagents` is unaffected.

One platform caveat: this doesn't apply on Amazon Bedrock, where `multiagent` takes only the `coordinator` type.